# Configuration review: settings affected by Claude Desktop v6.28899.2 and v6.28899.6

An administrator asked for a review of four items in an organization's Claude Desktop setup.

**`allowedMcpServers` and `deniedMcpServers`.** The administrator expected these Claude Code managed keys to govern every MCP (Model Context Protocol) server. Claude Desktop v6.28899.2 (2026-11-19) returned them to their behavior from before 6.6395.0: in Chat and Cowork they didn't apply to servers under Settings > Developer, and servers that had been stopped ran again. To make the lists apply there, add this key in the same place as the two lists:

```json
"desktopMcpServersListScope": "all"
```

**`PostToolUse` logging hook.** This hook in Claude Code's managed settings was meant to record every tool call. After v6.28899.2, such hooks no longer ran for calls refused before the tool started, so the log lost those entries and shouldn't be read as a record of refusals.

**`allowedWorkspaceFolders`.** The reviewer noted that the list of folders didn't include Claude Code's `plans` folder. In local Code sessions, v6.28899.2 allowed Claude to read plans in that folder, and to write them there in Plan mode, even though it lies outside the listed folders. The change was made so that Plan mode works.

**`scheduledTasksEnabled`.** This item concerned third-party (3P) deployments. In v6.28899.6 (2026-11-20), the limit for new recurring tasks in a Code session, `/loop` among them, rose from 7 days to 30, and on an SSH host these tasks could go on using the organization's provider with the app closed. Setting the key to `false` turned off all scheduled tasks, taking effect at each session's next start.